**Glossary: terms used for Anthropic's IP addresses**

**Outbound address.** An address from which Anthropic opens a connection to one of your systems, such as an MCP server. The word describes Anthropic's view, so your own network sees this traffic as incoming. The listed IPv4 ranges are `160.79.104.0/21` and `153.61.208.0/20`.

**Inbound address.** An address at which Anthropic accepts connections for the Claude API, Claude Console and claude.ai. On your network, it is the destination of outgoing traffic.

**Overlap.** The inbound range `160.79.104.0/23` lies within the outbound range `160.79.104.0/21`, and Anthropic intends it that way. Firewall rules still work per direction. Admitting requests from the `/21` doesn't let your machines connect out to the `/23`, and permitting outgoing connections to the `/23` doesn't admit Anthropic's requests.

**Fixed address.** A listed address that doesn't change without notice. Not all traffic uses fixed addresses.

**Changeable address.** An address outside that promise. Claude's hosted browser uses the entries under `Claude-Agent` at claude.com/.well-known/sail, which can change over time. Some calls on Claude Platform on AWS, and on some other clouds and regions, come from unlisted addresses that can also change.

**Phased-out address.** An outbound address that Anthropic has stopped using. There are five, and any firewall rule or IP allowlist entry for them should be deleted:

```text
34.162.46.92/32
34.162.102.82/32
34.162.136.91/32
34.162.142.92/32
34.162.183.95/32
```